What goes on the bill for the Python call below? Every token sent to Claude Opus 5.6 counts as input, including what the `tools` parameter contributes. Every token generated in reply counts as output. Because the search runs on Anthropic's side, each search performed adds a usage-based charge as well.

```python
import anthropic

client = anthropic.Anthropic()
response = client.messages.create(
    model="claude-opus-5-6",
    max_tokens=4096,
    tools=[{"type": "web_search_20260209", "name": "web_search"}],
    messages=[{"role": "user", "content": "What is the latest on the Mars rover?"}],
)
```

Input tokens, output tokens and server-side tool usage together make up tool use pricing on the Claude API.